**Lab Exercise: Preparing the Shell for MCP Tunnel Setup**

*Goal:* supply every input that the setup component of MCP tunnels needs, then run it twice. MCP tunnels are a Claude Platform research preview, and this exercise uses the Docker Compose deployment with programmatic access through Workload Identity Federation. Work from the `mcp-tunnel/` directory that holds `docker-compose.yaml`.

**Part 1: know the inputs.** The `setup` service passes five variables through from your shell.

| Variable | Value | When to set it |
|---|---|---|
| `ANTHROPIC_FEDERATION_RULE_ID` | `fdrl_...` | Always |
| `ANTHROPIC_ORGANIZATION_ID` | Your organization ID | Always |
| `ANTHROPIC_IDENTITY_TOKEN` | OIDC JWT | Always |
| `ANTHROPIC_WORKSPACE_ID` | `wrkspc_...` | The rule is scoped to a non-default workspace |
| `TUNNEL_ID` | `tnl_...` | Attaching to an existing tunnel |

**Part 2: obtain the identity token.** The JWT comes from the identity provider of the host you are deploying on. Register the issuer, set the subject on the federation rule, and mint the token. Before moving on, compare two strings: the audience you requested while minting and the audience on the rule. They must match.

**Part 3: predict the workspace.** With `TUNNEL_ID` unset, setup will create a tunnel. Write down where it will land. The answer is the workspace named in `ANTHROPIC_WORKSPACE_ID`, or the organization's default workspace if you set nothing.

**Part 4: run setup twice.**

```bash
docker compose run --rm setup
docker compose run --rm setup
```

*Expected result:* one tunnel. The first run stores the tunnel ID and certificate authority (CA) in `data/`. Because `setup init` is idempotent over that directory, the second run finds both and reuses them.